A QA analyst called Ngozi is setting up a saved request in her team's API testing tool to look up a credential kept in a vault. The URL is filled in, but the version and beta header fields are blank, and she wants values that match Anthropic's own examples.

The Claude API examples for the beta Retrieve a Credential endpoint, `GET /v1/vaults/{vault_id}/credentials/{credential_id}`, pair these two headers:

```
anthropic-version: 2026-10-21
anthropic-beta: managed-agents-2026-04-01
```

The same pair appears in all three examples: the direct call to `api.anthropic.com`, the Claude Platform on AWS call and the Google Cloud (Anthropic managed) call. Both headers are listed as optional for this endpoint. Ngozi enters the two values once in her shared request settings, and only the URL and the platform-specific authentication and workspace details change between platforms.